Running allowed custom tool calls, posting their results and reconnecting are chores that the TypeScript SDK can take over for a Claude Managed Agents session. You pass it your tool definitions, and you set `maxIdleMs: 0` if you want no idle timeout. The helper that does this work is the session tool runner, built with `toolRunner` in the SDK's `beta` namespace. In the example, `runTests` is a custom tool made with `betaZodTool`.

```typescript
// maxIdleMs: 0 means no idle timeout.
const runner = client.beta.sessions.events.toolRunner(session.id, { tools: [runTests], maxIdleMs: 0 });
```